Porting a Claude Opus 5.5 integration from the Claude API to Amazon Bedrock means editing the model string, since `claude-opus-5-5` is not the Bedrock form. The prefix to add depends on the destination. For Amazon Bedrock (bedrock-runtime), the prefix has two parts and the resulting model ID is `global.anthropic.claude-opus-5-5`. For the platform listed simply as Amazon Bedrock, the prefix has one part and the model ID is `anthropic.claude-opus-5-5`.